An engineer is writing a general-purpose client library that wraps the Claude Messages API for agent builders. One planned option cuts upload size by sending only new turns, and she wants the option's help text to say accurately where it can be used.

The option rests on message threads, a beta feature that keeps a conversation on the server for a short time. It is used through `/v1/messages` with the `thread` parameter and the beta header `message-threads-2026-08-12`.

Her help text should state that message threads are not HIPAA eligible. Threads also don't support organizations that have HIPAA readiness enabled. The API rejects most unsupported thread requests with a 400 error and the code `thread_unsupported_request`, and the value `hipaa` in `error.details.unsupported` means the organization has HIPAA readiness enabled. On that error, the library can send the full conversation without `thread`.